**Q: Confused: Amazon Bedrock is listed as supporting eager input streaming, yet our Haiku 4.5 deployment answers with a 400 once the tool has the field. Who's wrong?**

Both observations are accurate. Amazon Bedrock is a supported platform for `eager_input_streaming`, the tool-definition field that makes a tool's input stream as it's generated instead of being buffered per parameter. Older Bedrock deployments are the exception: Opus 4.5 / 4.6, Sonnet 4.0 / 4.5 and Haiku 4.5 have returned 400 on the field.

When one of those deployments rejects it, remove `eager_input_streaming` from the tool definitions you send there. The tool then gets the default behavior, in which each input parameter is buffered and validated before any `input_json_delta` event is emitted for it.